**Reading a `Required flag` error after `cmd | ant ...`**

`Required flag` is the error that Anthropic's `ant` CLI usually reports when a request body was supposed to come from a running command and `ant` did not read it. The CLI waits at most 10 ms for stdin, so a late body leaves a required field of the Claude API request unset. This error appears only when a required field is absent. With all required fields already supplied, `ant` sends the request minus the body and gives no warning, so a successful call does not show that the body arrived.